# Design note: tooling Claude for month-end close

**Goal.** Give Claude the data and methods a close team needs before anyone writes custom instructions, while keeping record changes under control.

**Data.** Connectors link Claude to systems the team already runs. NetSuite supplies GL detail, balances, and budget lines for close and variance questions. Ramp adds spend data when a variance needs a closer look. Microsoft 365 reaches workbooks, templates, and earlier commentary in SharePoint or OneDrive. Snowflake provides actuals and budget tables, and it is relevant if finance reports from a data warehouse. A team on QuickBooks, Xero, or another system looks through the full list of finance connectors instead.

**Methods.** Adding the Finance plugin gives Claude a procedure for variance analysis, reconciliation, journal entries, and other close tasks from the start. These procedures are skills, each written for one task and invoked in any chat with / followed by the skill's name. Two of them:

- `/reconciliation` reconciles accounts by setting GL balances against subledgers, bank statements, or third-party data.
- `/variance-analysis` splits financial variances into drivers and adds narrative explanations and waterfall analysis.

Where the team's process differs from the default method, the plugin can be customized so its skills follow that process.

**Controls.** Whether Claude pauses for approval before an action like changing a record depends on the user's permission setting. That setting is not the whole picture once work is automated, since scheduled tasks have an approval mode of their own and a new task may be set to act without asking. The rule for this setup is that whoever creates a scheduled task opens it afterward and checks the mode.